An operations engineer at a sales-coaching startup plans to kick off an application on Friday evening, paste the resulting link into a team chat, and let a colleague finish on Monday. The startup wants to offer customer-controlled storage for the Claude traffic it serves through Amazon Bedrock.

That plan breaks two rules of the Enterprise Frontier Safeguards (EFS) platform application: the link must be opened within an hour, and it must be treated as a secret. With outbound identity federation already on in the AWS account, he starts the application using the AWS CLI:

```bash
aws bedrock start-trusted-access-program-account-application \
  --program-identifier anthropic-efs-platform \
  --region us-east-1
```

The response contains an `applicationToken`, which goes at the end of this address:

```text
https://portal.anthropic.com/partner-login/aws#applicationToken=<application token>
```

The link opens the Verification Portal. He reschedules the command for a time when the application can continue within the hour, and keeps the link out of the chat.